Working out what advice costs in a Claude Managed Agents (beta) session takes two pieces of information: a price and a token count. The price is that of the advisor model, the one the primary thread consults during a turn, because consultations are billed at its rates. The token count is reported in the usage of the advisor thread that ran the consultation. Session totals already include these tokens, so adding them to the totals again would count them twice.